A team making an engineering copilot for bridge design runs structural simulations that take many minutes. They reach Claude through Amazon Bedrock (bedrock-runtime), had planned on Claude Mythos 5, and want the copilot to discuss other parts of the design while a simulation runs.

That calls for async tools on the Messages API, which let the application report a call as `status: "running"` and return the simulation output later. On bedrock-runtime, 13 models qualify: Claude Fable 5.2, Claude Mythos 5.2, Claude Fable 5.1, Claude Mythos 5.1, Claude Fable 5, Claude Opus 5.6, Claude Opus 5.5, Claude Opus 5, Claude Opus 4.8, Claude Sonnet 5.6, Claude Sonnet 5.5, Claude Sonnet 5 and Claude Haiku 5.5. Claude Mythos 5 is not among them, so the team can choose Claude Mythos 5.1 or 5.2. They must call through InvokeModel rather than Converse, and outside AWS GovCloud.